**Q: I wrote a project plan several lessons ago in the AI Fluency course. Now that I'm about to run it with Claude, am I locked into what I decided back then?**

No. In Claude Academy's "AI Fluency: Framework Foundations" course, the first step of the Description-Discernment loop exercise is to pull up the plan you created in Lesson 5 and review it before you execute anything.

Look at your delegation decisions in particular. These are the choices about which tasks would benefit from human expertise, which from AI capabilities, and which from collaboration between you and the AI. A quick review is enough. If what you have learned since Lesson 5 changes your view, you are free to refine the plan, for example by moving a task you assigned to Claude into the collaborative group.